Upgrading an Anthropic SDK can change which credential wins on a host that has both an active profile and Workload Identity Federation variables. The Python SDK before 2.0, the TypeScript SDK before 1.0 and the PHP SDK before 1.0 prefer the active profile, and that TypeScript range also puts a `default` profile first. Current SDKs try federation earlier than the active profile, because they follow the credential order of the Anthropic CLI (`ant`) without its platform steps.